**An MCP server entry that was dropped and reported as an error**

One reason an entry goes unused when a TypeScript Agent SDK app updates its MCP servers is that the entry names a built-in server, one the Claude Code CLI launched when it started up. Claude Code discards such an entry instead of applying it. The app learns about it from `errors`, the `Record<string, string>` field of `McpSetServersResult`, which is the value returned by `setMcpServers()`.